**Approving one specific install command after reading it**

Before anything new runs on his workstation, Daniel, a site reliability engineer, likes to read it. A Claude Code plugin he wants comes from a marketplace that declares a command to run, and he wants to approve the text he read and nothing else.

He starts with `claude plugin install formatter@my-marketplace --json`. When that run displays the marketplace-declared command and doesn't run it, the `failed` result includes a `shownCommand` object. Among its fields are the command as displayed, the plugin it belongs to, and the command's `sha256`. After reviewing it, he re-runs with that hash:

```bash
claude plugin install formatter@my-marketplace --accept-command <sha256>
```

The `--accept-command` flag requires Claude Code v2.1.271 or later, takes the place of `-y`, and can't be combined with it. Daniel must run it from his own terminal, because it has no effect inside a Claude Code session.